Base tools are the tools every shopping agent in anthropics/commerce-agents carries regardless of flow, including the cart tools and `checkout`. The commerce-builder plugin's `/add-commerce-flow` command has their behaviors pinned once in evals. "make it three" updates the line, checked with `cart_item_count`. A browse turn never writes, checked with `never_calls`. Checkout is staged and never reported as placed. A turn owing no component sends none, checked with `no_ui`.